Hannah, a QA lead at a newsletter company, was told that the signup fix was "verified" by a passing end-to-end test. New subscribers still aren't getting through, and she wants to know how both can be true.

The `incident-investigate` checklist in Anthropic's claude-tag-oncall plugin describes this trap: the test that "verified" a fix may bypass the broken part. An end-to-end check proves only the path it actually enters. One that injects its input downstream of the failing component has never exercised that component, however green it runs.

Before trusting "verified", the checklist says to ask where the check enters the pipeline, and to verify a fix "through the same door the real traffic uses". If Hannah's test writes straight into a later stage and skips the signup form, it says nothing about a fault in the form.